A `504` in the browser does not automatically mean a Zoom transcription failed. If backend logs show `200` for the same request, the mismatch should be treated as a timeout race at the browser or edge. This guidance applies to hosted flows using fast mode, the synchronous single-file option in Zoom AI Services Scribe, and it comes from the `scribe` skill of the Zoom plugin for Claude.